Containers down, job done, thinks the volunteer who maintains a community orchestra's sheet-music server. Claude's connection to the library has been stopped, but two things from it still sit on the machine.

Removing a Docker Compose install of an MCP tunnel in Claude Enterprise includes two cleanup tasks on the host. The first belongs to the step that stops the tunnel stack: remove any daily renewal of this install from the host's schedule.

The second comes last, after an Owner has archived the tunnel. The stored credentials are deleted so that a new install doesn't use the same certificate authority (CA) again:

```bash
sudo rm -r /path/to/mcp-tunnel/data
```

The volunteer types the full path of this install's `data/` directory. A full path protects other directories named `data`, such as the one that holds the orchestra's scanned scores.